# Self-test: trust and deliverables in a Claude API skill eval

These exercises concern evals built through `/claude-api build-eval`. The runner executes and grades test cases, and a report builder turns its results into `report.html`.

**1. A user approved `runner-scaffold.mjs` with `--approve-harness`. A package under `node_modules/` later changes. Does the harness-integrity gate notice?**

No. The recorded sha spans the runner, any lockfile next to it or in the launch directory, and `_state.json.harness_paths`. Neither `node_modules/` nor an unlisted file is part of it.

**2. What limits what can execute during unattended hillclimb rounds?**

The allowlist entry for the runner command. The sha merely reveals changes to the files it digests.

**3. A team writes its runner in Python because it has no `node` or `bun`. May it skip the gate?**

It may not. The replacement hashes its runner file together with `_state.json.harness_paths` and declines to run on a mismatch until the user, never the AI agent, approves again. It also retains `--variant`, `--model` and `--reps`, rep-aware filenames with resume, backoff, a wall-clock ceiling per case and a failure sidecar.

**4. An agent proposes a custom `index.html` as the eval's result. Is that acceptable?**

No. The user is owed the report from one of the skill's builders, and a hand-rolled HTML index does not replace it.

**5. Sort these by builder: tags column, trend chart, trace links, per-round diff, rendered tool calls.**

`build-report-lite.mjs` supplies the tags column and trace links. Its single static page also has a per-variant summary and sortable columns for primary metric per variant, split and prompt. The trend chart, per-round diff and rendered tool calls require the full `build-report.mjs`, as do rendered attachments, side-channel columns and a score for every metric.